**Q: How do I tell whether my project calls for the Zoom plugin's high-volume meeting platform pattern?**

The Zoom plugin, a partner-built Claude plugin in Anthropic's knowledge-work-plugins repository, lists four situations in which to use it:

- Multiple workers or services create meetings concurrently.
- You need durable event processing.
- Missed webhook events are unacceptable.
- You need a degraded-but-safe mode during Zoom or network instability.

Take a backend where several services call the Zoom REST API to create meetings at the same time: it fits the first situation. The pattern itself is a distributed design that creates large numbers of meetings and keeps their state accurate under retries, webhook delay and partial outages.